**`cache_control: {"type": "ephemeral"}`**

The `cache_control` parameter enables prompt caching, the Claude API's storage and reuse of prompt context, for the content block that carries it. The Claude Cookbook tutorial of August 14, 2024 set its value to `{"type": "ephemeral"}` in Python calls to `claude-sonnet-4-5`. That tutorial's baseline call left the parameter out and was non-cached. Here `book_content` is a string holding the text of a book:

```python
{
    "type": "text",
    "text": "<book>" + book_content + "</book>",
    "cache_control": {"type": "ephemeral"},
}
```